Creating a new group in Claude Enterprise is not enough to let its members go live. The administrator still has to grant the group its surfaces, meaning products like Claude chat or Claude Code, then scope its connectors, set its spend cap and add a dashboard filter for it. These follow-on tasks arise because the rollout's other decisions hang their settings on the groups that Structure defines. Working out such effects ahead of a change is called predicting a cascade.